Client-side fallback for Claude refusals consists of three steps. Step one is detection: the code sees `stop_reason: "refusal"` on a Claude API response. Step two is the resend, in which the same request goes to a second model, such as `claude-sonnet-5-5` after `claude-haiku-5-5` declined. Step three is staying put: the conversation continues on the second model, so the app stores that model with the conversation and uses it for later turns.